An employee at a design agency has lost a laptop, and Farah on the help desk wants to revoke that person's company single sign-on token in Zoom. Searching the list of calls, she finds several that mention tokens and needs to tell them apart.

The Zoom Users API has three token-related endpoints, as inventoried by the Zoom plugin in Anthropic's knowledge-work-plugins repository. DELETE `/users/{userId}/token` revokes a user's SSO (single sign-on) token, and its operation ID is `userSSOTokenDelete`; this is the call Farah wants. GET on the same path, `userToken`, gets a user's token instead. The third, GET `/users/me/zak` (`userZak`), gets the user's ZAK and has `me` in the path in place of a user ID.

```
DELETE https://api.zoom.us/v2/users/{userId}/token
```

The plugin's reference advises checking each operation's exact scopes on the Zoom API Hub before implementation.